A network engineer named Femi has created two certificate files for his team's proxy and has them in a folder on an Ubuntu VM. The machine will run Claude Code sessions, and he needs it to trust that proxy.

A Claude Code self-hosted runner has to trust the certificate authorities (CAs) of the self-hosted Agent Proxy, which is in public beta. On the VM, from the folder that contains the two CA files, Femi copies them into place:

```bash
sudo install -D -m 644 -t /usr/local/share/ca-certificates/agent-proxy interception-ca.crt serving-ca.crt
```

Then, as root, he runs the commands from the `RUN` line that adds the Agent Proxy CAs to the runner image. That step creates `/etc/ssl/agent-proxy-cas.pem`, the file that the example runner unit names in `NODE_EXTRA_CA_CERTS`.

The commands are written for Debian or Ubuntu on x86-64, and the CAs belong in the VM image rather than in the first-boot step.